Signing in to other apps with Claude is a beta feature that lets a person use a Claude account to sign up for, and sign in to, apps that Anthropic doesn't manage. Its benefit is one less login to manage. Support varies, since not every app offers the option. A Claude account is required, but someone without one can create it when asked to log in. On Enterprise plans, a person can't sign up for an app while connecting it to Claude.